`message_start`, `content_block_start`, `content_block_delta`, `content_block_stop`, `message_delta` and `message_stop` are the events of the Claude API's raw SSE (Server-Sent Events) stream for a simple text response, listed in the order they arrive over HTTP without an SDK. The first and last fire once each. `content_block_delta` fires for each token or chunk between the block's start and stop events, and `message_delta` follows the closed block with `stop_reason` and usage.

```
event: message_start
event: content_block_start
event: content_block_delta
event: content_block_stop
event: message_delta
event: message_stop
```

Each event's `data:` line is omitted above.